**Q: The Zoom Video SDK gives me three buffers per frame, Y, U and V. They're all the same size, like R, G and B channels, correct?**

That's mistaken. In YUV420 (I420), the raw video format described in the Zoom plugin's Linux Video SDK guide in Anthropic's knowledge-work-plugins repository, the three planes differ in resolution. The Y plane carries luminance, meaning brightness, at full resolution. The U and V planes carry chrominance, meaning color, and each is stored at 1/4 resolution. The guide's diagram shows it with a Y plane of four rows of eight values next to U and V planes of two rows of four values each, so 32 Y values go with 8 U values and 8 V values.